The `/explore-data` skill in Anthropic's data plugin (anthropics/knowledge-work-plugins) turns its column profile into recommendations. It suggests the best dimension columns for slicing data, defined as categorical columns with reasonable cardinality of 3-50 values. It names key metric columns, which are numeric columns with meaningful distributions, and time columns suitable for trend analysis. It also points out natural groupings or hierarchies apparent in the data, and potential join keys (ID columns, foreign keys) linking to other tables.